`"type": "url"` in an image block's `source` gives Claude an image hosted online, with the address in the `url` field. The block sits in the user message's content list, and a text block with the question comes after it. Amazon Bedrock and Claude Models on Google Cloud (Google managed) do not offer this source type. An Anthropic Python SDK example with `claude-opus-5-6`:

```python
import anthropic

client = anthropic.Anthropic()
message = client.messages.create(
    model="claude-opus-5-6",
    max_tokens=1024,
    messages=[{
        "role": "user",
        "content": [
            {"type": "image", "source": {"type": "url", "url": "https://platform.claude.com/docs/images/vision-example.jpg"}},
            {"type": "text", "text": "Describe this image."},
        ],
    }],
)
print(message)
```